AUTONOMAD, a travel plugin for Claude, describes its booking flow in its marketplace listing as a short sequence. The user tells Claude the trip they want, and AUTONOMAD finds real flights, hotels and tours. After the user has picked among them, Claude gives one link that books everything together with a single payment. The listing sums up the result as "No booking each piece separately."